**Case study: bolt.new's waterfall graph bug and Claude Opus 4.6**

*Setting.* bolt.new was among the small group of customers that Anthropic lets test pre-production research models days before a new Claude model goes live. Anthropic's February 9, 2026 article says such customers use real workloads to learn a model's strengths, its breaking points, and whether it can ship to their own users at public launch.

*Method.* For Claude Opus 4.6, bolt.new created a dedicated Slack channel, and its testers deliberately avoided trading early impressions so that they wouldn't bias each other. The company used its automated eval platform, which tests build quality, bug fixing, codebase understanding and design aesthetics, alongside hands-on stress testing.

*Problem.* One developer had a bug in a waterfall graph. Five-plus attempts with the previous model had failed to fix it.

*Diagnosis.* Claude Opus 4.6 diagnosed the bug on the first try and found two things:

1. Eight parallel HubSpot API searches were firing simultaneously.
2. Additional queries were bypassing rate-limit protection, because they used raw fetch instead of the project's rate-limited wrapper.

*Assessment.* Garrett Serviss, VP of Marketing at bolt.new, summed up the company's experience: "Opus 4.6 diagnosed bugs on the first try that we'd failed to fix across five-plus attempts with previous models. The jump in reasoning depth is real."